**Handoff memo: the pacing module for our Claude benchmark**

Dana,

You are taking over the module that paces benchmark traffic. It uses an official OpenAI SDK aimed at `https://api.anthropic.com/v1/`, which is Anthropic's OpenAI SDK compatibility layer for the Claude API. We use it only to compare models, which is its main purpose. It is not considered a production-ready solution for most use cases.

The module reads response headers directly and tracks two budgets, one for requests and one for tokens. Each budget has a ceiling, a remainder and a reset:

| Budget | Ceiling | Remainder | Reset |
| --- | --- | --- | --- |
| Requests | `x-ratelimit-requests` | `x-ratelimit-remaining-requests` | `x-ratelimit-reset-requests` |
| Tokens | `x-ratelimit-tokens` | `x-ratelimit-remaining-tokens` | `x-ratelimit-reset-tokens` |

Please do not "correct" the ceiling column. OpenAI's names, `x-ratelimit-limit-requests` and `x-ratelimit-limit-tokens`, look more consistent, but the Claude API does not return them. The remainder and reset headers keep their OpenAI names and are fully supported. The limits themselves follow Anthropic's standard limits for the `/v1/messages` endpoint.

Two other headers needed no work when we switched. The `retry-after` header is fully supported, so the wait logic reads it as before. So is `authorization`, and our credential is now a Developer API key from the Claude Console in place of the OpenAI key.

One piece of old code is gone on purpose. It searched error text for certain phrases to decide whether to pause. The layer keeps its error format consistent with the OpenAI API, yet the detailed messages are not equivalent. Message text should serve logging and debugging only, so the module now writes it to the log and bases pacing on the headers.

Sam